**We already maintain a code search index over our giant repository. Can Claude Code use it, or is it stuck opening files one by one?**

It can use it. When your organization already runs a code search service or a RAG index (a retrieval index over the code) for the repository, you can expose it as an MCP tool through an MCP server. Claude then sends queries to that tool instead of reading files directly.

This is useful in a large codebase because file reads unrelated to the task can fill the context window, which costs tokens and degrades performance. MCP servers are one of three on-demand mechanisms for centralizing conventions and reference content in Claude Code; skills and plugins are the other two.